**Field notes: reading a response from Claude Platform's cost analytics endpoint**

These entries explain what comes back from the Usage and Cost Analytics API (beta), which serves `/v1/organizations/analytics/usage` and `/v1/organizations/analytics/cost`.

**`amount` and `list_amount`.** Both are `/cost` fields, written as decimal strings and measured in cents. The first is what remains after discounts, with credits not yet applied. The second is the list price.

**`null` dimensions.** A request may group by up to five `group_by[]` dimensions, and any dimension left ungrouped appears as `null`. The `/cost` endpoint can additionally split by `cost_type` and `token_type`, which sit outside the five. Grouping by `description`, which the legacy cost report offered, does not exist here. Filters are shared: each one works on both endpoints.

**`data_refreshed_at`.** This timestamp marks the end of complete data. Records typically arrive within 4 hours and may need as long as 24. A query whose `ending_at` is at or before a previously observed `data_refreshed_at` gives stable results, although even closed months can be revised later. The invoice settles billed amounts.

**Empty `data`.** No rows does not prove zero spend. When nothing has landed yet for any part of the range, `data` is empty and `data_refreshed_at` is `null`. An unknown ID or a misspelled `models[]` value raises no error and simply matches nothing. On Claude Enterprise, filtering on `api_key_id`, `workspace_id` or `service_tier` matches nothing as well.

**`service_tier: "priority"`.** Traffic under a Priority Tier commitment carries this value on `/usage`. On `/cost` the same requests contribute zero token cost, and the fee for the commitment is absent from the analytics data, so heavy priority usage beside a small cost total is expected.